A CRM administrator at a commercial cleaning company is asked to "get Claude a key" for HubSpot so account managers can ask about clients and open deals. She is staring at HubSpot's long list of permissions and does not know which to tick.

For the HubSpot connector in Claude Tag, the key comes from a private app that she creates in HubSpot. While creating it, she selects the read scopes the team needs. The typical set covers contacts, companies, and deals:

```text
crm.objects.contacts.read
crm.objects.companies.read
crm.objects.deals.read
```

These three are the usual choice, and she picks according to what her team needs Claude to read. HubSpot's own guide to private apps is at https://developers.hubspot.com/docs/apps/legacy-apps/private-apps/overview. The private app's token then goes into the **Claude's private app token** field when the connector is added under **Organization settings > Claude Tag > Claude's connectors**.